Learning about an unlink before a request gets refused takes extra calls, and earlier knowledge costs more of them. An app that uses Linked billing, in the Claude Platform OAuth beta, can spend those calls in two places. It can verify one customer's link just as that customer begins a billable action, or it can sweep its whole customer list at intervals. These are the "before you bill" and "on a schedule" checks.